**`system` messages in `messages`: retry steps for Claude Sonnet 5**

`system` messages inside the `messages` array aren't supported by Claude Sonnet 5. When a conversation that contains them is refused and you retry it yourself on `claude-sonnet-5`, do three things:

1. Leave the `system` messages out of the retry.
2. Send no credit token, so the retry doesn't redeem fallback credit.
3. Keep those messages in your own conversation history.